A tooling engineer named Wen likes how built-in calls in a Claude Code mod read, such as `$.store.get('notes')`, and wants a greeting routine of her own to be reachable in that same style. A mod is a plugin whose JavaScript or TypeScript hooks run on Claude Code events, and `$` is the mods API.

What she needs is a new namespace, the middle part of a call like `$.store.get`. A mod adds one by returning it from an `engine.create` hook in its `register` function. This hook adds `$.greeter.hello`:

```javascript
on('engine.create', async ($, e, next) => {
  const api = await next(e)
  return { ...api, greeter: { hello: async ({ name }) => 'Hello, ' + name } }
})
```

The hook awaits `next(e)`, spreads that result into the object it returns, and places `greeter` beside it. Mods need Claude Code v2.1.287 or later.